**Where the new key's ID and expiry show up**

Creating an environment key on a self-hosted Claude Managed Agents server gives you three values: the key, its ID and its expiry. The command prints the key itself, while standard error carries the ID and the expiry. Its input is a different credential, the server API key, which you pipe in from `ANTHROPIC_API_KEY` and mark with `-key-file -`. The admin CLI subcommand that does this is `mint-key`:

```bash
echo "$ANTHROPIC_API_KEY" | ./cma-server-admin mint-key -base-url http://127.0.0.1:8400 -env env_01595EKxaaTTGwwY3kyXdtbs -key-file -
```